Reading a Claude Enterprise organization's connectors, the remote MCP servers added for its members, takes a key with one of three scopes. With an Admin API key, `read:connectors` works and so does `read:org_audit`. With a Compliance Access Key, the scope is `read:compliance_org_data`, and it is not accepted when the Compliance API is not enabled. These are the accepted credentials for List Connectors, the beta Claude Connectors API endpoint at `GET /v1/organizations/connectors`.